Michael Sakowski is a co-founder of Crunched, an AI Excel analyst for Excel power users in finance and consulting. In Anthropic's case study on the company, he credited Anthropic with helping Crunched tailor its product more narrowly. His words were: "Anthropic allowed us to be more specific in the workflows we tailor to, delivering higher time savings."